**Q: Which file types does Claude for Manufacturing save?**

The plugin's shared reply rules match the format to the content:

| What it is | File |
|---|---|
| Controlled document: customer quote, supplier RFQ package, NCR, escape notification, 8D, trade study memo | `.docx` |
| Table someone works in: internal cost sheet, bid comparison, ranked candidates, scrap or downtime lists | `.xlsx` |
| Report or dashboard | HTML page, per `artifact-style.md` |
| Record (contract payload, day record, register row) | its contract's format |

An RFQ is a request for quotation, an NCR is a nonconformance report, and a record is a handoff to another skill or a store. A document should be saved as a file wherever the person downloads from a file card, as in Cowork.